# Planning problem: adding a storage alert endpoint to a crowded organization

An organization on the Claude API uses organization webhooks (beta). Its endpoint list shows 27 entries with `state` set to `enabled` and 5 set to `disabled`. The infrastructure team wants one more endpoint for `external_storage.failed` and `external_storage.recovered`, the events about buckets used as customer-owned storage.

**Is there room?** No. The ceiling is 32 organization webhook endpoints, disabled ones included, and 27 plus 5 is 32. Disabling another endpoint changes nothing. The team can delete an unused endpoint or add the two event types to the `enabled_events` of an existing one.

**Which disabled endpoints are unused?** The `disabled_reason` string helps to sort them. It holds text when Anthropic disabled the endpoint and is `""` otherwise. An endpoint that Anthropic disabled may be one that somebody still depends on, so the team asks its owner before deleting it.

**What must a new endpoint satisfy?** The create request names one event type or more in `enabled_events`. The `url` uses HTTPS on port 443 and a public domain name. An IP address isn't accepted. The URL also has to differ from that of every other enabled organization webhook endpoint in the organization.

**Does silence after setup mean the buckets are fine?** It doesn't. A bucket that was already failing Anthropic's daily check before the events were added might produce no `external_storage.failed`, although its `status.healthy` field reads `false`. The team therefore lists its buckets and reads that field on the day it subscribes. It repeats the read regularly, because when buckets at several organizations, this one among them, begin failing on the same day, both events and the notification emails might be missed. In that case `status.healthy` is usually `false`.